**Q: Which account should run the renewal job for a Docker Compose MCP tunnel, and is cron mandatory?**

On a Claude Enterprise MCP tunnel, the job must run as a user with access to Docker. Cron is one example of a scheduler. What matters is that the command runs daily and that a failure raises an alert.

```bash
cd /path/to/mcp-tunnel && docker compose run --rm -T setup renew-cert --output=dir:/data --renew-before=720h
```

Replace the path with your deployment directory. The server certificate lasts 90 days and this command is what renews it, so wire up the alert when you create the schedule. You don't need the job if you use your own server certificate.